**`AnthropicVertexClient` and `UserProfiles`**

`AnthropicVertexClient` is the client for Vertex AI in the Anthropic C# SDK's Anthropic.Vertex package. It does not support `UserProfiles` requests. Version 0.7.0 of Anthropic.Vertex, released on 2026-10-20, made that limit explicit: the release changed the client to throw `NotSupportedException` when a `UserProfiles` request is made on it.